Noor, a platform engineer at a travel company, found a refresh token in `.credentials.json` on her test laptop after signing in to Claude Code. She would like terminals to match Claude Desktop's brokered sign-in, which stores no refresh token.

Her organization manages Claude Code from the Enterprise Admin Console and lets it sign in to the company gateway with the browser, since it can't use the Entra broker (the operating system's Microsoft sign-in component). For a gateway or an Amazon Bedrock proxy, the fix is on the **Connection** page. Noor fills in **Scopes** without `offline_access`. If **Bearer token** is set to **Access token**, she also turns off **Append offline_access**. Two consequences follow: the **Scopes** value applies to Claude Desktop as well, and developers have to sign in again each time the token expires.